**Running a Claude Code hook right after a tool succeeds**

To act the moment a tool call finishes successfully in Claude Code, a hook is attached to an event that matches by tool name, using the values `PreToolUse` matchers use. Authors of hooks in managed settings can't assume success, because in the main conversation their hooks fire after certain failed calls too and need logic for either outcome. The event with this timing is `PostToolUse`.